Champions, in a Claude Enterprise rollout, are enthusiastic early adopters who help drive adoption across their teams. Anthropic recommends selecting 2–3 champions per department or team. The organization gives them early access and advanced training, and equips them with talking points and demo guidance. It also creates a champions Slack channel or Teams group for peer support, and it recognizes and rewards what champions contribute to adoption.